**Q: Which approvals for a project's MCP servers count in a folder I haven't trusted yet?**

Three sources of approval for `.mcp.json` servers (the project-scoped MCP servers defined at a project's root) apply in Claude Code even before you accept the workspace trust dialog:

- your user settings in `~/.claude/settings.json`
- managed settings
- settings passed with `--settings`

Approvals committed to the project's own `.claude/settings.json` are not on that list, since a cloned repository can't approve its own servers. Rejections follow a broader rule: a `disabledMcpjsonServers` entry in any settings file still rejects the server, even in a folder that isn't trusted. To trust a folder, run `claude` in it and accept the dialog.